A warehouse operations manager sent forty colleagues the link to a shift overview she made in Claude Cowork in May 2026. The overview needs a correction, but she hesitates, expecting to email everyone a replacement link and field questions from those who bookmarked the old one.

She won't need a second email. Her overview is a live artifact, meaning it was made in Cowork before August 19, 2026, and the way to change it is to republish it. She opens it, clicks "Share," and chooses to republish it as a new artifact. Because she already shared it, the dialog shows the existing link. People who have that link see the new version without needing a new one. After republishing, she can edit the overview like any other artifact and make her correction.